One path, /v1/organizations/service_accounts/{service_account_id}, serves both for reading and for changing an organization service account, and the HTTP method decides which happens. In the Anthropic Go SDK, the GET request belongs to the beta method `client.Beta.Organization.ServiceAccounts.Get` and the POST request belongs to the beta method `client.Beta.Organization.ServiceAccounts.Update`. The example uses `client` for the SDK client, `ctx` for a `context.Context` and `serviceAccountID` for the ID string.

```go
// query is an anthropic.BetaOrganizationServiceAccountGetParams
current, err := client.Beta.Organization.ServiceAccounts.Get(ctx, serviceAccountID, query)

// params is an anthropic.BetaOrganizationServiceAccountUpdateParams
updated, err := client.Beta.Organization.ServiceAccounts.Update(ctx, serviceAccountID, params)
```